`client = anthropic.Anthropic()` is the whole client setup for a Python workload in the spiffe-helper arrangement for Idira Secure Workload Access (SWA):

```python
client = anthropic.Anthropic()
```

The Anthropic Python SDK finds its Workload Identity Federation settings in the environment: `ANTHROPIC_FEDERATION_RULE_ID`, `ANTHROPIC_ORGANIZATION_ID`, `ANTHROPIC_SERVICE_ACCOUNT_ID`, and `ANTHROPIC_WORKSPACE_ID`. It loads the JWT-SVID, SWA's short-lived identity token, from the file named by `ANTHROPIC_IDENTITY_TOKEN_FILE`. Each time a new access token is needed, the SDK reads that file again. Keep the file readable only by the workload, because any process that reads it can call the Claude API as the workload.